Workforce Identity for Vertex in Claude Desktop is described by three managed settings: an audience, a billing project and an OIDC (OpenID Connect) identity provider. The provider is an object with the strings `issuer`, `authorizationUrl`, `tokenUrl`, `clientId` and `scopes`, plus the integer `redirectPort`. JSON configurations place the three at `inference.credential.audience`, `inference.credential.userProject` and `inference.credential.oidc`. For plist or registry deployment, the matching MDM keys are, in the same order, `inferenceVertexWorkforceAudience` (string), `inferenceVertexWorkforceUserProject` (string) and `inferenceVertexWorkforceOidc` (object). Claude Desktop v1.10628.0 shipped them on 2026-06-02.